During a demo rehearsal, a sales engineer finds that every request to his hosted research agent fails, yet the container is still up. He had assumed a dead server would be noticed automatically.

The Modal hosting guide in Anthropic's claude-cookbooks repository explains the behavior. According to the guide, Modal keeps a sandbox running until the `timeout=` passed to `Sandbox.create` expires. Modal does not probe `GET /health`, the liveness endpoint that the agent image exposes. If the server inside the sandbox dies, the sandbox stays up and requests fail until the timeout reaps it.

A running sandbox is therefore no proof that the agent is answering. He can check `/health` on the tunnel URL, which needs no token and returns `{"status": "ok"}` from a live server, and recreate the sandbox if it is silent.